Last week a cheese importer's developer changed `inference.provider` to `gateway` on the self-hosted Managed Agents server that hosts its supplier-email agents. The session reviews used to complete, and now the page shows **Failed**.

Those reviews are risk detection checks, which look through agent sessions and flag high-risk ones. A server's setup can stop a check, and `inference.provider` set to `gateway` is one such setup.

The wording on the page depends on history. Where an earlier check completed, as it did here, the label is **Failed**, and its tooltip can say that the server's setup stopped the check. Without an earlier completed check, the page says "Last check couldn't start" instead. In both cases the developer finds the reason in the server log.